**Our traffic is a mix of quick lookups and nasty bug reports. Do I have to sort them myself so Claude only reasons hard on the bugs?**

Adaptive thinking handles that. With it, the amount of reasoning Claude does before answering scales to each request: a one-fact question gets little thinking or none, while a tricky bug gets thinking at length. In the Messages API, on a model such as `claude-opus-5-6`, the request setting is:

```python
thinking={"type": "adaptive"}
```

That one Python argument can serve both kinds of traffic. If you later want to shift how readily and how deeply Claude thinks, adjust effort: raise it when answers are shallow, and lower it when routine requests cost too much or take too long.